A crop-irrigation startup runs its backend in Rust. One developer wants a small program, rather than manual clicks, to link the company's Google Cloud bucket to many Claude workspaces, but the admin calls she expects aren't available in her project.

She is setting up customer-owned storage, part of Enterprise Frontier Safeguards (EFS, in beta), which keeps a workspace's Sealed Safety Data in a bucket in the company's own cloud account. Scripting it goes through the Admin API, and in the Anthropic Rust SDK those methods are turned on by the `admin` feature:

```bash
cargo add anthropic --features admin
```

With the feature on, her program authenticates with an access token that has the `org:admin` scope, set in `ANTHROPIC_AUTH_TOKEN`, with `ANTHROPIC_API_KEY` unset. The setup file that creates the bucket still comes from the Claude Console.